**Q: I run ads on Reddit and saw something called Reddit Ads Optimizer in the Claude marketplace. What is it, exactly?**

Reddit Ads Optimizer – Automations.app is a plugin listed in the Claude marketplace on claude.com, and you can add it to Claude from its listing page. It is made up of nine skills for working on Reddit Ads. All nine are read-only, so their job is to examine, review and draft rather than to alter your campaigns. Among them are reddit-ads-action-plan, reddit-ads-ads-policy, reddit-ads-budget-pacing, reddit-ads-community-targeting, reddit-ads-landing-page and reddit-ads-objectives-experiments, each covering a different part of advertising on Reddit.